**Which requests a Google-managed project's storage bucket covers**

If a request in a Google-managed project names no user profile, or names a user profile that lacks its own bucket for the project, it is covered by the customer's Cloud Storage bucket set for the region. The Claude API's beta Data Controls API calls this the customer-owned storage control. Its type is `BetaGoogleManagedProjectStorageControl`, which is either `BetaGoogleManagedProjectStorageDisabled` or `BetaGoogleManagedProjectStorageEnabled`.